For a travel-guide site, a Claude Managed Agents (beta) agent verifies opening hours across many listings in a dynamic workflow run. The developer wants to log the message that tells the agent its run is over, and searches the event stream for it without success.

That message is the run's ending notice. After `workflow_run.status_ended`, the server sends it to the agent, and the agent takes a turn on it. The notice is not an event on any stream, so there is nothing to wait for or log. The events of the agent's turn do appear, and those are what the site can record.

One case skips all this. When a run ends because the session was archived or terminated, the agent gets no notice and takes no turn; `session.status_terminated` follows instead, and the client should handle it.